# Troubleshooting Tool Schemas with the Anthropic Python Library

A tool schema is the dictionary that describes one of your functions to Claude when you use tools with the Claude API. These are three things to check when a schema gives trouble.

## Type errors appear when the schema is used with Claude's API

Import `ToolParam` from the Anthropic library and wrap the dictionary in it:

```python
from anthropic.types import ToolParam

get_weather_schema = ToolParam({
    "name": "get_weather",
    "description": "...",
    "input_schema": {
        "type": "object",
        "properties": {
            "location": {
                "type": "string",
                "description": "The place to get the weather for."
            }
        },
        "required": ["location"]
    }
})
```

`ToolParam` is not strictly needed for the tool to function. Its value is better type checking: it heads off type errors and makes the code more robust.

## The tool's purpose is not coming across

Reread the top-level `description`, which is crucial to Claude's understanding of when a function should be used. The recommended length is 3-4 sentences. Confirm that the text answers three questions:

- What does the tool do?
- When should Claude use it?
- What kind of data does it return?

If any answer is missing, add a sentence for it.

## The arguments are not laid out correctly

Compare `input_schema` with the shape in the code above. It declares `"type": "object"`, each argument is an entry in the `properties` map, and `required` is a list of argument names. For `get_weather`, that means a string property called `location` whose name also appears in `required`.